Claude Code users looking to move past basic use are pointed to four mechanics in one Code with Claude session. The first is getting CLAUDE.md right, the second is using MCP to wire tools in, the third is turning a team's knowledge into packaged skills, and the fourth is running auto mode in a safe way. According to the session's own description, these are what set "real leverage" apart from basic Claude Code use. The session that takes up all four is titled "Beyond the basics with Claude Code."